A brewery owner sold more cases this month and also raised prices, and she wants to know how much of the revenue gain came from each. The financial-statements skill in Anthropic's finance plugin defines these drivers of a variance.

The volume effect is the change in volume at prior period rates. The rate/price effect is the change in rate or price at current period volume. If she moved from 1,000 cases at $20 to 1,100 cases at $22, the volume effect is 100 x $20 = $2,000 and the price effect is $2 x 1,100 = $2,200, together the full $4,200 gain.

Two further definitions apply to her other questions. The mix effect is a shift in composition between items with different rates or margins. A timing effect is items shifting between periods, which the skill says is not a true change in run rate.